**The search-discovery skill in Claude Commerce Agents**

Anthropic's `anthropics/commerce-agents` repository on GitHub defines two commerce agents built on Claude: a shopping agent that a business embeds in its app for customers, and a merchant agent that staff use to run the back office. Among the shopping agent's skills, the written instructions that guide it through a kind of task, is `search-discovery`, kept at `shopping-agent/skills/search-discovery/SKILL.md`.

The skill applies when a customer describes a need instead of naming a product. Its description reads:

```yaml
name: search-discovery
description: Turning a described need (several constraints, a gift, a choice between candidates already in view, a search that came back empty or sold out) into a shortlist and a pick. Not needed when one search for the thing the customer named answers the request.
```

Its stated aim is to "turn the need the customer described into a few options and a recommendation, in as few turns as the request allows."

The rule on questions fits that aim. Searching is the default. A budget, a size or a recipient that the agent was not given would only narrow the shortlist, so the agent is told to run the search anyway and ask about the gap in the text of its reply. A question comes before the search in one case only: the search cannot be run without the missing fact, as with a stay that has no dates. Even then, the agent asks that one question.

A second rule covers how the search is phrased. The skill instructs the agent to word its query in the vocabulary of the catalog and to leave the customer's own phrasing behind.